**Turning on thinking for an older Claude model**

To get thinking from a Claude 4.5 or earlier model that supports only extended thinking, send the `enabled` type together with a token budget. In this Claude API request shape, `N` is a placeholder for your number:

```text
thinking: {"type": "enabled", "budget_tokens": N}
```

If the API instead answers with status 400, type `invalid_request_error` and the words `adaptive thinking is not supported on this model`, the request used `{"type": "adaptive"}`, a mode that such a model refuses.